`credential_limit_exceeded` is the error code that the Claude Tag API returns with status `400` when you add a credential to a Bundle that already holds 100. The count covers every credential in the Bundle, including any that people added, and not only those created through the API. This API is a beta that only Claude Enterprise organizations can use.